**Q: Sales manager here. In the Windsor.ai for CRM & Pipeline plugin for Claude, how do I see which fresh leads nobody has followed up on, and how do I get a view of the pipeline per owner?**

Two commands cover this. `/new-leads` lists the new leads and contacts of the last 7 days with their source, owner and stage, and it also shows the leads with no follow-up yet. `/pipeline-report` gives a CRM pipeline report by stage, value and owner. That report can come from HubSpot, Salesforce, Pipedrive, GoHighLevel, Zoho or ActiveCampaign, which the plugin connects through Windsor.ai.